The status of a phone invitation in the Zoom Video SDK for Linux is passed with a failure reason type, in `onInviteByPhoneStatus(PhoneStatus status, PhoneFailedReason reason)`. A successful callout join has its own method, `onCalloutJoinSuccess`, which carries the `IZoomVideoSDKUser*` and a `const zchar_t* phoneNumber`. For a call to a CRC device, status changes go to `onCallCRCDeviceStatusChanged`. The Zoom plugin's Linux API reference in anthropics/knowledge-work-plugins declares all three in the C++ callback interface `IZoomVideoSDKDelegate`.

```cpp
virtual void onCalloutJoinSuccess(IZoomVideoSDKUser* pUser, const zchar_t* phoneNumber) = 0;
virtual void onCallCRCDeviceStatusChanged(ZoomVideoSDKCRCCallStatus status) = 0;
```